`web_fetch_20260318` is the latest version of Claude's web fetch tool, which retrieves webpages and PDF documents. In its default configuration it is not eligible for Legacy ZDR or EFS ZDR, two zero data retention (ZDR) arrangements. The reason is shared by all versions since `web_fetch_20260209`: they use dynamic filtering, where Claude runs code to filter fetched content. Restrictions also apply to Covered Models under web fetch's ZDR eligibility. This definition turns dynamic filtering off:

```json
{
  "type": "web_fetch_20260318",
  "name": "web_fetch",
  "allowed_callers": ["direct"]
}
```